`UserProfileEnforcementActionNextStep` is a type in the Claude platform's User Profiles API giving the next step on an enforcement action, which is an unresolved limit Anthropic has placed on the entity a profile represents.

```
UserProfileEnforcementActionNextStep = "verify"
```

The value `verify` means the end user can clear the action by passing an identity check. More values may be added, and one that is not recognized should be read as `null`.